**Q: How do I control how long Claude Code waits for a response to start on the first try?**

Set `CLAUDE_STREAM_FIRST_BYTE_TIMEOUT_MS` to 1 or more. It controls how long the first attempt of a streaming request waits for response headers. Claude Code clamps your value to between 10 seconds and 30 minutes, then adds one second for every 32KB of request body.

```bash
export CLAUDE_STREAM_FIRST_BYTE_TIMEOUT_MS=300000
```

That example asks for 5 minutes before the body-size allowance. The wait never exceeds one second less than a positive `API_TIMEOUT_MS`. In a Claude apps gateway session, the first-byte deadline runs only when you set this variable to `1` or more, and versions before v2.1.307 ignored the variable in those sessions.